**History-editing check on Bedrock accounts and Vertex projects, by first-use date**

The history-editing check rejects resent thinking blocks after a change to the system prompt, tools or earlier messages. On models such as Claude Fable 5.1 and Claude Opus 5.5, its 400 is only a possibility while `thinking.block_binding.prefix_mismatch_behavior` is unset. On Bedrock and Vertex, that possibility applies to accounts and projects that first used Claude there on or after August 31, 2026. Those that started earlier might or might not get the error. Age therefore rules nothing out, and every account faces the same fix: an application that stops editing history.